The average score held and the Claude API cost dropped, but the new configuration for a puzzle-level generator swings widely from run to run. Its developer is unsure whether to call the migration a success. In an eval-driven cost search, the winner faces a pre-registered confirm: fresh runs judged against criteria written down in advance, which can include a stability clause. A winner can fail that clause.

It happened in a measured frontier-hard migration. The chosen configuration drew 11 of 20 on the selection pass, then 11, 6 and 11 across three fresh confirm runs, and it failed on stability. The honest verdict was that the cost cut was firm, mean quality was comparable within noise, and results were noisier than baseline. The developer should report cost, mean quality and stability separately in the same way, using the confirm runs' numbers.